**`/fork` no longer starts a subagent in my session**

*I've always used `/fork` in Claude Code to spin off a subagent inside the current session. Now it creates something separate. Where did the old behavior go?*

It moved to `/subtask`. Claude Code 2.1.212, released July 17, 2026, changed `/fork` to copy your conversation into a new background session while you keep working. The copy gets its own row in `claude agents`. The in-session subagent that `/fork` used to launch became `/subtask` in the same release.

```
/fork      copy the conversation into a new background session
/subtask   launch an in-session subagent
```

Type `/subtask` for your old workflow, and choose `/fork` when you want a separate background copy of the conversation.